Having used the `prompt-audit` subcommand to review the prompts, skills and tool descriptions of a travel-booking assistant, a developer now wants to lower the whole Claude API bill. She plans to start the job, leave for lunch, and return to a finished report.

The fitting tool is `/claude-api cost-optimize`, but it runs differently from the prompt audit. It is interactive by design and is not expected to complete in one shot. It turns to the user in two situations. The first is missing context for a cost lever, meaning a change that lowers spend. For example, the repository may not show how a good itinerary is judged. The second is any step that would spend real money, such as a paid baseline run, whose expected cost is stated and approved first. She should stay available to answer questions and approve spending.